An agent reference is the object form of a roster entry in Claude Managed Agents (beta), shaped `{type: "agent", id, version?}` and listed in a coordinator's `subagents.predefined_agents`. Supplying `version` pins the subagent to exactly that version. Leaving it out still results in a pin: the entry is fixed to whichever version is latest at the time the coordinator, the delegating agent, is saved. This Python entry holds an existing agent `test_writer` at version 4:

```python
{"type": "agent", "id": test_writer.id, "version": 4}
```